Typing a task straight into a new Claude conversation, with no mode chosen first, is how work starts on some accounts. People used to the legacy flow may look for a **Cowork** option in the message box and not find it, nor a **Chat** option beside it. One explanation is that Chat and Cowork are combined for that account, which hides the two separate choices. In that situation, describing the desired result in any new conversation is the whole procedure for getting Claude Cowork going.